The UI5 plugin for Claude, a SAPUI5 / OpenUI5 plugin in the Claude marketplace, has four listed capabilities. It creates and validates UI5 projects, it accesses API documentation, it runs the UI5 linter, and it retrieves development guidelines and best practices for UI5 development. These functions span setting up a project, checking it, looking up reference material and getting guidance on how UI5 code should be written.